Starting a session with no connection to Anthropic requires the VM workspace bundle and the Claude CLI binary to be on the device already. A standard install of Claude Desktop on third-party (3P) downloads both from `downloads.claude.ai`. The package that carries both inside it, checked against checksums compiled into the app, is the offline installer. Expect a much bigger file than the standard installer when you move it onto your network.